**Consolidating plant data without changing the ERP**

A plant that joins its ERP, maintenance and export data with the Claude for Manufacturing plugin gets two files back, a consolidated dataset and a data quality report, while its systems of record receive no writes. "It reads, joins, and hands back files" is the description given of the skill responsible, `data-consolidate`, which emits both deliverables in Step 8, the last step of its workflow.